**A report link that worked last week**

A sales director tells helpdesk technician Priyanka that the link to a Claude usage analysis opened for him last week and no longer does. Before chasing browser problems, she wants to see whether the report's audience changed.

The link points to a Smart Report, an aggregate analysis of the organization's usage over a date range. The Compliance API logs `claude_insights_report_sharing_updated` when an organization admin, or the delegate who ran the report, changes who it is shared with. A delegate is a member the organization allowed to run reports on a limited scope. The activity covers two things: which organization members may open the report by link, and whether they may open the rendering that attributes findings to individual members.

```http
GET /v1/compliance/activities?activity_types[]=claude_insights_report_sharing_updated
```